A developer at a logistics company runs a small service that reviews staff conversations with Claude, and once in a while she worries that a flaky network link could make one request count twice in her dashboards. Her service is an AI security server for Inference hooks, a feature available only to Claude Enterprise organizations: Anthropic sends it a signed HTTPS `POST` for each governed request, and it replies with an allow or deny verdict.

The fix is to deduplicate on the `webhook-id` header. That value is unique for each delivery. Anthropic retries exactly once, after 100ms, and only when the connection attempt fails, and the retry carries the same `webhook-id`. Those two properties make the header an idempotency key, meaning a value that identifies repeats of one operation. She checks incoming IDs against those already handled and counts each one only once.